A company sells a contract-drafting assistant to law firms, built on Claude Platform. One large firm says it wants the stored data to land in a cloud bucket in its own account, and the developer is unsure who does which part of the work.

Enterprise Frontier Safeguards (EFS), which is in beta, supports a customer holding their own bucket in Amazon S3 or Google Cloud Storage. The work splits three ways. The company that runs the Claude Platform organization registers the firm's bucket. The firm itself creates the bucket, along with any encryption key it wants to hold. After that, the company links a workspace to the firm. So the developer doesn't create anything in the firm's cloud account: registering and linking belong to the company, and creating the bucket and key belongs to the customer.